**Questions and answers: why a Claude agent makes fewer simultaneous tool calls than expected**

*Do I have to enable parallel tool calls in the Claude API?*
No. A parallel tool call is one of several `tool_use` blocks in the same assistant response, and Claude 4 and later models produce them by default when more than one tool would help with the request. Prompting is a way to get more of them, and it raises the likelihood for all models.

*Does every model batch its calls equally?*
Claude Fable 5.1 may issue fewer parallel tool calls than earlier models. The difference is most noticeable in long agent loops where the next reads are only implied: custom coding agents, bash and text editor harnesses, and computer use. Standard function calling on Claude Fable 5.1 is unaffected. For these loops, add an instruction to batch independent tool calls.

*Which system prompt is recommended when the default isn't sufficient?*
Use the stronger prompt enclosed in `<use_parallel_tool_calls>` tags. It tells Claude to invoke all relevant tools simultaneously for independent operations and to "Prioritize calling tools in parallel whenever possible." It then gives two examples. Reading 3 files should mean 3 tool calls in parallel, and multiple read-only commands like `ls` or `list_dir` should always run in parallel. Its last sentence reads: "Err on the side of maximizing parallel tool calls rather than running too many tools sequentially."

*Can I encourage it for one request only?*
Yes, through the user message. "Check the weather in Paris and London simultaneously." is the better form of "What's the weather in Paris? Also check London." An explicit request also works as encouragement, for example: "Please use parallel tool calls to get the weather for Paris, London, and Tokyo at the same time."